**Protecting Core Maintainer agenda time in MCP**

Core Maintainers of the Model Context Protocol (MCP) have limited capacity to review proposals, so it helps when a proposal arrives already shaped by domain experts and backed by prototypes. Working Group review supplies that preparation ahead of the Core Maintainer agenda. Contributors also need to see where priorities lie and what got deferred, which is the purpose of the public SEP review queue. Both are part of the rationale for SEP-3398 (Release Cycle Updates), accepted 2026-10-14.